# Troubleshooting: Cowork won't start in the Claude desktop app on Linux

Cowork, the part of the Claude desktop app for longer agentic work, depends on a QEMU and KVM virtual machine when it runs on Linux (beta). Match the symptom to its cause below.

**"Cowork requires hardware virtualization (KVM)"**
Hardware virtualization is off. Turn it on in the machine's firmware settings.

**"Cowork requires QEMU"**
The QEMU and UEFI firmware packages are absent. A plain `apt install claude-desktop` brings them in by default, since they are recommended packages. They get skipped when the app was installed with `--no-install-recommends`, or when the system is a minimal image that leaves recommended packages out. Cowork displays the `apt install` command to run. Restart the app afterward, because it checks requirements only once at launch.

**`/dev/kvm` is accessible, but your user isn't in the `kvm` group**
Access to `/dev/kvm` alone isn't enough. Some desktop environments grant it without the group, but Cowork also uses `/dev/vhost-vsock`, which opens only for `kvm` group members. Join the group, then log out and back in:

```bash
sudo usermod -aG kvm $USER
```

**Cowork says the kernel lacks the virtualization support it needs**
Two conditions together produce this report: `/dev/vhost-vsock` is missing, and the running kernel has no module directory under `/lib/modules`. Cowork also states that the support can't be added manually. ChromeOS and container-based Linux environments commonly have this combination.